Marketing analyst Ines needs mood scores for every tweet that mentions her brand. A chatty reply in place of numbers leaves a hole in her spreadsheet.

The Claude API's `tool_choice` parameter can force Claude to use one particular tool, which suits a job where the same tool should always run. In the Anthropic Python SDK, Ines sets `type` to `tool` and supplies the name of a tool she has defined in her `tools` list:

```python
response = client.messages.create(
    model="claude-haiku-5-5",
    max_tokens=4096,
    tools=tools,
    tool_choice={"type": "tool", "name": "print_sentiment_scores"},
    messages=[{"role": "user", "content": query}],
)
```

The model matters. Claude Haiku 5.5 accepts forced `tool_choice`, while Claude Opus 5.5, Claude Sonnet 5.5 and Claude Fable 5.1 reject it with a 400 error. On those three models, Ines would use `{"type": "auto"}` with an explicit instruction naming the tool, add `"strict": true` to the tool definition, or use structured outputs (`output_config.format`).